Lucía runs a bookkeeping service that AI assistants reach through a Model Context Protocol (MCP) server. Integrators keep emailing to ask which permissions their app has to request, and she keeps replying with the same list.

The MCP specification 2026-07-28 gives her server a place to state this in the protocol. An MCP server can include a `scope` parameter in its `WWW-Authenticate` challenge, the HTTP header that accompanies a `401 Unauthorized` response. The parameter indicates the scopes, OAuth's term for permissions, that are required for accessing the resource.

Sending `scope` is something servers can do and is not a requirement. Lucía can add it to the same header that can also carry `resource_metadata`, and MCP clients are already required to parse `WWW-Authenticate`. The scope semantics and the matching client behavior are defined in the specification's Scope Selection Strategy.